**Can I switch off dynamic workflows on our self-hosted Claude Managed Agents server? I assume existing agents just carry on without them.**

You can switch them off, but that assumption is wrong. The setting is `workflows.enabled` (environment variable `CMA_WORKFLOWS__ENABLED`), which decides whether agents can start workflow runs. It defaults to `true`.

When you set it to `false`, agents that have workflows can't start sessions at all. They don't fall back to running without workflows, so find out which of your agents have workflows before making the change. The setting belongs in the server's YAML settings file, and the servers need a restart after you edit that file.